# Worked example: updating a shell profile after a Claude Code upgrade

Priya uses Claude Code with Google Cloud's Agent Platform and has just moved to v2.1.354. Her shell profile holds older settings, with `<region>` standing for a region name:

```bash
export TASK_MAX_OUTPUT_LENGTH="40000"
export VERTEX_REGION_CLAUDE_4_6_SONNET="<region>"
export VERTEX_REGION_CLAUDE_4_8_OPUS="<region>"
```

**Step 1: drop the dead line.** `TASK_MAX_OUTPUT_LENGTH` has been a no-op since v2.1.277, which removed it together with the `TaskOutput` tool. It once limited the characters of background task output that this tool kept; Claude now uses `Read` on the task's output file.

**Step 2: name the new models.** A region override variable covers the model in its name, so her two lines concern Claude Sonnet 4.6 and Claude Opus 4.8. Opus and Sonnet names place the version before the family, as in `VERTEX_REGION_CLAUDE_5_OPUS` and `VERTEX_REGION_CLAUDE_5_SONNET`.

**Step 3: check that her version has them.** Claude Code gained `VERTEX_REGION_CLAUDE_5_5_OPUS` in v2.1.280, `VERTEX_REGION_CLAUDE_5_5_SONNET` in v2.1.284, `VERTEX_REGION_CLAUDE_HAIKU_5_5` in v2.1.293, and `VERTEX_REGION_CLAUDE_FABLE_5_2` in v2.1.321. The two 5.6 variables came in v2.1.354, so all are available to her.

**Step 4: use the fallback where it fits.** She wants Opus 5.5 and Opus 5.6 in one region, and separate regions for Sonnet 5.5 and Sonnet 5.6:

```bash
export VERTEX_REGION_CLAUDE_5_5_OPUS="<region-a>"
export VERTEX_REGION_CLAUDE_5_5_SONNET="<region-a>"
export VERTEX_REGION_CLAUDE_5_6_SONNET="<region-b>"
```

`VERTEX_REGION_CLAUDE_5_6_OPUS` is unset, so the Opus 5.5 value also applies to Claude Opus 5.6. Sonnet 5.6 has the same fallback to the Sonnet 5.5 variable, which her third line overrides. The fallback has one exception: it does not apply when the 5.5 value is global and `CLOUD_ML_REGION` is set.